An admin attaches a key to a workspace on the Data retention page of the Claude Console, and the change goes unrecorded in one Google Cloud log. So does a change to a workspace's storage or its Anthropic Human Review, to a storage destination, or to the policy for new workspaces. For Claude Models on Google Cloud (Anthropic managed), including setup of the beta Enterprise Frontier Safeguards, the log that omits these changes is Cloud Audit Logs.